**Shared PHP code for hosted and self-hosted Managed Agents**

*Our PHP library talks to Claude Managed Agents, and one team now points it at a self-hosted Claude Managed Agents server. Anything to watch with async tools?*

Two things. First, leave async tools (the mode where the agent continues while tool calls run) off on a self-hosted Claude Managed Agents server. That rule concerns the self-hosted server, which is a different thing from a self-hosted sandbox.

Second, that server leaves `async_tools` out of its session responses. Reading the missing field throws an error in the PHP SDK, and the Java and C# SDKs throw as well. If your library inspects `async_tools` on each session, skip that read for sessions that come from the self-hosted server.